**What's the nested `cache_creation` object in my Claude response?**

*New to prompt caching. `usage` has both `cache_creation_input_tokens` and `cache_creation`.*

The first is the total number of tokens written to the prompt cache. The second splits that total by how long the entries live:

```json
"usage": {
  "input_tokens": 2048,
  "cache_read_input_tokens": 1800,
  "cache_creation_input_tokens": 248,
  "output_tokens": 503,
  "cache_creation": {
    "ephemeral_5m_input_tokens": 148,
    "ephemeral_1h_input_tokens": 100
  }
}
```

Here 148 tokens went into 5-minute entries and 100 into 1-hour entries, and 148 + 100 gives the 248 total. The 5-minute figure can include writes that you did not request. The Claude API caches the results of server tools such as web search automatically, and those writes can show up under `ephemeral_5m_input_tokens`.